**Surely a Skilljar course counts for whichever account is signed in on the day that course arrives in Claude Academy?**

Not quite. For the Admin API's enrollment list, whichever of two events came first decides where an enrollment counts:

1. The member enrolled in the course on Claude Academy. It counts toward the organization or personal account that they were signed in to at that time.
2. The member brought the course over from Skilljar, the former course site. It counts toward the organization or personal account that they were signed in to when they first brought courses over.

For Skilljar courses, then, the sign-in that matters is the one at the first transfer. If any of those courses counts toward your organization, courses that arrive from Skilljar later can count toward it too.